**I assumed I'd pass the invite's ID as a query string or in a JSON body when retrieving an organization invite from the Claude API. Which is it?**

Neither one. The Get Invite endpoint of the Claude API takes the ID as a path parameter, meaning a value embedded in the URL path itself. The parameter is called `invite_id`, it is a string, and it is the endpoint's only path parameter. It holds the ID of the invite to retrieve and goes at the end of `GET /v1/organizations/invites/{invite_id}`. For an invite whose ID is `invite_015gWxCN9Hfg2QhZwTK7Mdeu`, the URL becomes:

```
https://api.anthropic.com/v1/organizations/invites/invite_015gWxCN9Hfg2QhZwTK7Mdeu
```